Your code on Claude Platform needs a Model Context Protocol (MCP) server, and that server is already exposed to the internet. There is no private network to get into, so an MCP tunnel (research preview on Claude Platform) is the wrong tool, and a direct connection is the recommended route. What you built determines the connector. Choose the Messages API MCP connector for a Messages API app, or the Claude Managed Agents MCP connector for a Managed Agents agent.